**Q: My backend is filling up with tool definitions and handlers for Claude. Is there a way to get them out of my server?**

Yes, that is what the Model Context Protocol (MCP) is designed to do. It moves two jobs off your server: defining the tools and executing them. Both go to dedicated, specialized MCP Servers. Take a GitHub tool like `get_repos`. Without MCP, its schema and its function both live in your code. With MCP, the schema and the function sit inside a GitHub MCP Server, and that server is the one calling GitHub. Your server connects to the MCP Server and keeps talking to Claude, and you no longer have to build every tool function yourself.